A program officer at a small foundation has three proposals on her desk. One studies a cellular process, one builds a new lab method, and one designs a cheap device for clinics. She needs a fair way to judge things so unlike one another.

The Optimization Function Selection skill in Anthropic's bio-research plugin (repository anthropics/knowledge-work-plugins) defines three main evaluation frameworks, each with two axes, because different types of projects should be evaluated by different metrics.

Basic Science asks how much we learned × how general or fundamental the object of study is. Technology Development asks how widely it will be used × how critical it is for the application. Typical Invention/Application asks how much good × for how many people.

Matched to her stack, the cellular study belongs under Basic Science, the lab method under Technology Development, and the clinic device under Invention/Application.